**EFS service accounts: three places they are listed**

EFS service accounts are the accounts that a VPC Service Controls perimeter has to allow when a platform offers Enterprise Frontier Safeguards (EFS, beta) on Claude Models on Google Cloud (Google managed). The EFS Terraform module lists them in `cms-setup/accounts.tf`. They show up as well in the commands for linking a Google Cloud project and in the commands for giving access to the encryption key. Because a perimeter can block setup, the platform talks to its Anthropic account team first.